The maintainer of a public directory of web-hosted tool servers wants a crawler to learn about each one without logging in, and to store the answer instead of asking repeatedly. Her workaround so far is emailing owners a questionnaire.

For Model Context Protocol (MCP) servers, the mechanism aimed at this need is the MCP Server Card proposal, SEP-2127. As SEP-2575 (created 2025-06-18) describes it, the Server Card defines a document for HTTP-based discovery:

```
.well-known/mcp.json
```

It suits HTTP for three reasons: no auth is required, it is cacheable, and it is indexable. Those properties match a crawler that reads such a document anonymously and keeps a copy. The Server Card is oriented to HTTP; for discovery that also works over the STDIO transport, SEP-2575 provides the `server/discover` RPC.